Honest scoring of a project's assumptions starts with arguing against oneself: the researcher tries to become convinced of being wrong instead of right. Scoring also requires keeping biological and technical assumptions apart, asking if the technical ones could get better with time, and recording where one assumption relies on an earlier one holding. Together these are the critical rules of Phase 3, Risk Scoring, in the Risk Assessment and Assumption Analysis skill of Anthropic's Bio-Research plugin.